**Questions and answers: locating a fault in a Zoom Windows Meeting SDK project**

The answers draw on the Windows troubleshooting checklist in the partner-built Zoom plugin for Claude, kept in `anthropics/knowledge-work-plugins`.

**Why does the compiler reject SDK types?** Three such errors trace to headers. `uint32_t` requires `#include <cstdint>` following `<windows.h>`. `YUVRawDataI420` requires `zoom_sdk_raw_data_def.h`. `AudioType` depends on order: `meeting_audio_interface.h` must precede `meeting_participants_ctrl_interface.h`.

**What about an abstract class error?** The class has to implement ALL of the interface's virtual methods.

**The program runs. How can I tell whether the SDK calls my listener?** Set breakpoints in `onAuthenticationReturn()` and `onMeetingStatusChanged()`, or print from inside the callback:

```cpp
void AuthServiceEventListener::onAuthenticationReturn(AuthResult ret) {
    std::cout << "[DEBUG] onAuthenticationReturn called! Code: " << ret << std::endl;
}
```

If execution never stops at the breakpoints, suspect the message loop. If it stops there and the code is wrong, the fault is in the logic.

**Which global codes show that a step was skipped?** `SDKERR_UNINITIALIZE` (7) indicates that the SDK was used without being initialized, and `SDKERR_UNAUTHENTICATION` (8) that it was used without being authorized.

**Which ones point to calling conditions?** A second SDK instance in progress gives `SDKERR_OTHER_SDK_INSTANCE_RUNNING` (14). Excessively frequent API calls give `SDKERR_TOO_FREQUENT_CALL` (18). A lack of permission gives `SDKERR_NO_PERMISSION` (12).

**Are codes 13 and 15 the same?** They are listed separately: 13 is `SDKERR_UNKNOWN`, an unknown error, and 15 is `SDKERR_INTERNAL_ERROR`, an SDK internal error.